# Decision guide: one prompt or a chain of Claude requests?

Developers using the Claude API can send a job as a single prompt or build a chaining workflow, in which the job becomes a series of smaller requests made in order. Four questions help with the choice, and a yes to any of them points toward chaining.

**Does the task have many requirements?** Complex tasks with multiple requirements are a main use for chaining, because each requirement or stage can get its own step.

**Does Claude keep ignoring part of a long prompt?** When Claude consistently skips some constraints, a chain is particularly useful. Long prompts that Claude struggles to handle consistently are among the cases where the pattern is most valuable.

**Must something happen to the output midway?** A chain has gaps between Claude tasks, and the developer may fill them with non-LLM processing, which is work done without a language model. If an intermediate result needs to be processed or validated before the job continues, those gaps are the place to do it.

**Should each interaction stay small?** Chaining also helps when the aim is to keep every exchange with Claude focused and manageable.

## Weighing the effort

A chain might seem like extra work compared with writing one prompt. It often produces better results than packing everything into a single request, but "often" is the accurate word, and the decision depends on the task. The judgment to make is whether the task is complex enough to benefit from focused, sequential steps. A task that draws a no on all four questions shows none of these signs.